**Q: I saw Getty Images in the Claude marketplace. What does it actually do?**

Getty Images is listed in the Claude marketplace on claude.com under the tagline "Search, license, and use premium visuals with ease." What it offers is the Getty Images MCP server, which makes a set of Getty Images tools available inside a Claude conversation. According to the listing, the server helps you find a creative or editorial image or video for a project, confirm the usage rights, and license the content without leaving the conversation. The listing describes that content as premium, non-AI generated and production-ready. Using it requires an existing Premium Access subscription or Editorial Subscription permission.